**EFS: generally available? And which terms govern it?**

Enterprise Frontier Safeguards (EFS) is still in beta, including when your company applies for it from a software vendor's link. It's offered under your own agreement with Anthropic. Examples of the terms that make up that agreement are the Internal use only terms, the [Commercial Terms of Service](https://www.anthropic.com/legal/commercial-terms), and the [Service Specific Terms](https://www.anthropic.com/legal/service-specific-terms). Those three are examples, so check what your company's agreement with Anthropic contains if someone needs the complete picture for your case.